A data scientist inherited several agents from a colleague and wants to know how hard each one is set to work per call. She suspects the colleague never chose a level for some of them and expects blanks.

There won't be blanks. In the Anthropic Terraform provider's `anthropic_beta_agents` data source, `items.model.effort` describes how hard Claude works on each inference call and is one of `low`, `medium`, `high`, `xhigh` or `max`. It is always present, because a level that was not supplied is resolved to the per-model default at save time.

`effort` is not a plain string. Each of the five levels is exposed as a read-only nested attribute, such as `items.model.effort.xhigh`, and none of them has listed attributes of its own.

```hcl
data "anthropic_beta_agents" "all" {}

output "agent_effort" {
  value = {
    for a in data.anthropic_beta_agents.all.items :
    a.id => a.model.effort
  }
}
```